An admin on Claude Enterprise who wants to see how the organization uses Claude Code has two routes to the numbers. For viewing, all reporting is reachable from Analytics in the Claude admin panel. For pulling data by code, such as commits, pull requests and lines of code, engagement per user, or usage and cost, the route is the Claude Enterprise Analytics API. Teams arriving from Claude Console must create a new key in the Enterprise organization to call it.